`design-system` is the exact name required for the folder that holds a design system inside its plugin in Claude Desktop on third-party (3P). A design system is a set of brand and style templates for Design and Slides. If one appears in the app but Claude can't read it, this folder name is the thing to check.

```text
acme-design-system/            one plugin
  .claude-plugin/
    plugin.json
  design-system/               the design system folder
    README.md
    tokens.json
    tokens.css
```